**Capping what an organization spends on Claude Code**

An organization that runs Claude Code on a third-party cloud can cap spending with that cloud's budget controls, or it can use a Claude apps gateway, which supports per-user spend limits. With Claude Console, the caps are organization and workspace limits. For Teams and Enterprise plans, the place to go is Organization settings at claude.ai/admin-settings/usage. These spend limits and rate limits together make up Claude Code's spend controls.